**Testing whether Claude can change content, without sending anything**

Arjun manages tools for a recruiting firm on a Claude Team plan. He wants proof that Claude can prepare mail for recruiters, but he doesn't want a test message reaching a candidate.

In Claude's Microsoft 365 connector, write tools are the ones that change content, such as by sending email or editing files. If they're on, Arjun can ask Claude:

```
Draft an email to myself, but don't send it.
```

He then looks for the draft in Outlook.

This pairs with a read test, in which he asks Claude to find a document he knows is in SharePoint. If either request fails on a Team or Enterprise plan, he checks the Microsoft permissions his tenant has approved: under **Organization settings > Connectors**, he opens the menu in the **Microsoft 365** row, selects **See details**, opens **Tools** or **Configuration** if tabs appear, and selects **Test permissions**.